**Q: I allowed the Microsoft sign-in and Graph hosts for the Microsoft 365 connector in Claude Desktop. Is that everything, or will people need more to pull down a Word file from SharePoint?**

File downloads need more. With the Microsoft 365 connector in Claude for Government, Claude Desktop calls Microsoft straight from the member's device, and downloading OneDrive and SharePoint files also requires network access to your Microsoft tenant's own SharePoint and OneDrive hosts. Office documents, such as Word and PowerPoint files, need one more entry: allow `*.svc.ms`. Microsoft lists that host with its SharePoint and OneDrive endpoints for each cloud the connector supports (Commercial and GCC, US Government GCC-High, and US Government DoD). For your Word file, allow both the tenant hosts and `*.svc.ms`.